**Q: My tweet sentiment prompt for Claude needs to cope with sarcasm. What specifically should I add?**

Add three things: a clear positive example, a sarcastic example, and context explaining why sarcasm should be treated carefully. Wrap each example's parts in XML tags so Claude can tell the input from the desired answer:

```
<sample_input>
Great game tonight!
</sample_input>
<ideal_output>
Positive
</ideal_output>

<sample_input>
Oh yeah, I really needed a flight delay tonight! Excellent!
</sample_input>
<ideal_output>
Negative
</ideal_output>
```

The first pair shows a straightforward "Positive" case. The second shows upbeat wording that should be labeled "Negative". Alongside these pairs, write a short explanation of why sarcasm needs careful treatment.